**What does "standalone" mean for a Claude Console organization?** *I thought every Console org sat inside some Enterprise tenant.*

Not every one does. A Claude Console organization is standalone when it has no parent organization, the top-level container that centralizes identity in a Claude Enterprise tenant. Such an organization is not part of any tenant, and it authenticates to the Compliance API with Admin API keys.

Send the Admin API key in the `x-api-key` header to `https://api.anthropic.com`. With the `read:compliance_activities` scope, it can read the Activity Feed at `GET /v1/compliance/activities`. The rate limit of 600 requests per minute is counted for that organization. Endpoints that require a Compliance Access Key, such as the directory and content endpoints, are out of an Admin API key's reach.